**Q: Questions for tax counsel in the international-expansion skill: what are they?**

In Anthropic's employment-legal plugin, the international-expansion skill drafts four questions for legal to put to tax counsel, filled in with the role type and country:

- Does hiring this role in this country create a permanent establishment (PE) or taxable nexus before the company has an entity?
- What is the exposure window if hiring starts before the PE question is resolved?
- How are equity awards (RSUs and options) taxed there, and is local tax counsel needed to advise employees at grant and vesting?
- If an entity is set up, what intercompany services agreement is needed between the subsidiary and the US parent?

Tax counsel is always required before the first hire.